**Worked example: replacing an EFS bucket in Google Cloud**

A team runs Enterprise Frontier Safeguards (EFS, in beta) on Google Cloud's Agent Platform and wants to move to a new Cloud Storage bucket. An engineer replaces the bucket setting through the data controls API, the beta API for a project's buckets and optional Cloud KMS keys. The call goes to the Claude API and not to Agent Platform.

The engineer's next idea is to delete the old bucket and revoke the access granted on it. Both actions would be mistakes at this point. Anthropic still needs the old bucket for data that is already stored, so it has to keep working in Google Cloud with its access grants intact. The same rule applies when a setting is removed or turned off, and it applies to keys as much as to buckets.

To find out when cleanup is allowed, the engineer retrieves the project's data controls and looks in `retired_buckets`. On the first check the old bucket is absent. That absence doesn't mean the bucket is free to delete: an item shows up in the list only after EFS has stopped using it for new data. A later check shows the bucket along with an `expires_at` time, and the team keeps the bucket until that time. An old key would appear in `retired_keys` and follow the same logic.

The team's cleanup tool is written in Go, so it reads `RetiredBuckets`, `RetiredKeys` and `ExpiresAt`, names that C# shares. A Java or PHP version would read `retiredBuckets`, `retiredKeys` and `expiresAt`.